**Q: Am I right that some fields on a Managed Agents `mcp_oauth` credential can't be edited after it's created?**

Yes. On an `mcp_oauth` credential, the OAuth type that a Claude Managed Agents vault stores for an MCP server, three fields are immutable: `mcp_server_url`, `token_endpoint` and `client_id`.

That is why the Sentry triage quickstart in Anthropic's claude-quickstarts repository replaces the credential and does not update it. The credential is created once. To re-authorize, you archive the old one with `ant beta:vaults:credentials archive`, re-run `./agents/setup.sh` and approve in the browser, which creates a new credential in the vault.